Admin API credentials are what the Usage and Cost Analytics API (beta) accepts from a Claude Console organization. A Console Admin API key qualifies, and so do other credentials of that kind, for example an access token with the `org:admin` scope. An individual Claude Console account can't create an Admin API key. It first has to set up an organization on the Console's Organization settings page, `platform.claude.com/settings/organization`.